Single-day activity summaries for an organization, typed as `anthropic.BetaAnalyticsSingleDayActivitySummary` in the Anthropic Go SDK (anthropic-sdk-go), come from the endpoint GET /v1/organizations/analytics/summaries. The SDK delivers them inside a `*pagination.PageCursor`. A Go program requests them through the beta organization analytics method named `client.Beta.Organization.Analytics.Summaries.List`, passing a context and a query.

```go
// client is the SDK client and ctx is a context.Context.
// query is an anthropic.BetaOrganizationAnalyticsSummaryListParams value.
page, err := client.Beta.Organization.Analytics.Summaries.List(ctx, query)
// page is *pagination.PageCursor[anthropic.BetaAnalyticsSingleDayActivitySummary]
```